**AgentCore Gateways as MCP servers**

Amazon Bedrock AgentCore Gateway is the AWS service that supplies MCP tools to agents in Claude Managed Agents on Amazon Bedrock (beta). On this platform every MCP server is an AgentCore Gateway, and you identify it by its Amazon Resource Name (ARN) instead of by a URL. The gateway has two further jobs: it holds the credentials for its tools, and it sets the names of those tools.